Subagents in the Claude Agent SDK, the workers that a lead agent spawns, send every result back into the lead agent's context. That arrangement is fine for four delegations and unsuitable for four hundred. The plan has the same home, existing only in Claude's context, so an interrupted run restarts its work from scratch. A dynamic workflow avoids both limits by keeping the plan in a script and the results in script variables.